How far one key reaches depends on how sessions are grouped. In a shared environment it reaches every session, while a workspace and environment dedicated to one trust boundary, one user for instance, confine it to that boundary's sessions. The difference arises because the Claude Managed Agents (beta) environment service key is scoped to a single environment's work queue. The split is worth considering when self-hosted sandboxes run untrusted code. Google Cloud (Anthropic managed) calls for separate projects, as the worker's IAM role spans all workspaces in a project. The practice is called untrusted workload isolation.